**We'd like Slack's audit log to show who brought Claude into each channel. Right now some entries name only the app. Is there a way?**

Ask members to add Claude Tag with Slack's invite command:

```
/invite @Claude
```

Slack records an invite as the inviting member's action, so the log entry names a person. The **Add to channel** and **Approve and post** buttons in a direct message with Claude work differently: Claude performs those joins with its own `channels:join` permission, Slack logs them as the Claude app with no inviter, and the member's selection isn't visible. Joins caused by an admin's auto-join channel pattern also appear with no inviter.